A security training company uses Claude to write long exercise scenarios. One scenario paused, the app asked to continue it, and that follow-up was refused after the earlier unfinished text had started coming back. The developer assumed the refused call was free, yet it was billed.

Resumable Messages, the beta feature of the Claude API (header `resumption-2026-10-08`) that resumes a turn, has a specific rule for this. The incomplete block is the part of the response left unfinished at the pause. If a resuming request is refused after the API has begun to replay that block, the customer pays for the request's input and for any new output.

The rates for a refusal partway through the response apply, and they apply whatever the refusal category is. The company's cost tracking should count such a refused request as part of the turn's spend.